**Q: I've always treated usage as the best predictor of renewal. Why would the agent in Anthropic's agent-sdk-workshop Account Intelligence breakout rank one person leaving above strong usage growth?**

The ranking comes from the breakout's mock sales playbook. `kb-churn-signals` lists "executive sponsor departure" as the #1 leading indicator of churn, regardless of usage metrics. The reasoning is that usage is a lagging indicator, one that reflects what has already happened, while losing a champion is a leading indicator, one that points to what is coming. An executive sponsor is the person who brought the product in and championed it internally. In the mock data, account A-2201 (Pelledryn Data Sciences) has usage up 40% quarter over quarter, but its sponsor announced a departure three weeks ago, so by the playbook it should be flagged.